The team behind an insurance claims assistant built on the Claude API knows its agent uses too many tokens but can't agree on a fix. The deciding question is where those tokens go, because Claude Platform has four approaches to tool context bloat, each aimed at a different source of pressure.

| Where the tokens go | Approach |
| --- | --- |
| Tool definitions loaded upfront | Tool search |
| Roundtrips of `tool_result` blocks (tool outputs returned to Claude) | Programmatic tool calling |
| Paying repeatedly for the same tool definitions | Prompt caching |
| Old `tool_result` blocks in history | Context editing |

If the claims agent carries many rarely used tools, tool search matches. If each claim triggers a chain of lookups that could run as one script, programmatic tool calling does. Stable definitions sent across many requests point to prompt caching, and long conversations full of outdated results point to context editing.